Each `wag` credential whose API record you saved before a rollback of self-hosted Claude Managed Agents stays where it is, and so does the vault that holds it. A `wag` credential is the vault entry that gives an agent access to an MCP server through workload authorization grants (beta). The rule holds even when an error message says to delete the credential.